OBF (On-Behalf-Of) and ZAK (Zoom Access Key) tokens are the two Zoom credentials that a Meeting SDK bot can supply, in addition to its JWT signature, when joining an external meeting. The bot-authentication reference in the partner-built Zoom plugin (anthropics/knowledge-work-plugins) sets a dividing date for them. Before February 23, 2026, providing a ZAK or an OBF token for an external meeting was optional. Starting February 23, 2026, one of the two is required.